**Publishing a list of connectors members can't request**

An internal help page could tell Claude Enterprise members which connectors the organization has shut off from requests. That list is available from `GET /v1/organizations/connector_request_blocks`, with single blocks at `GET /v1/organizations/connector_request_blocks/{directory_connector_id}`. Watch the placeholder: on block and request paths it means the `directory_connector.id` of the block or request, which differs from the `id` used under `/connectors`. Both paths sit in the Admin API's beta Connectors API, which needs the `anthropic-beta: ce-connectors-2026-09-16` header and excludes organizations with HIPAA readiness enabled.